**How to mask only the password in a `DATABASE_URL` for Claude Code sandboxed commands**

A connection string mixes one secret with parts that a tool still has to parse. A plain `mask` entry in Claude Code's `sandbox.credentials.envVars` setting swaps the entire value for a single sentinel (a placeholder), and the `extract` field narrows that to the secret alone.

1. **Name the variable.** The `name` has to begin with a letter or an underscore, and it may contain only letters, digits and underscores. `DATABASE_URL` qualifies.
2. **Set `mode` to `"mask"`.** On a `deny` entry Claude Code accepts the mask fields but ignores them, so `extract` would do nothing there.
3. **Write the pattern.** `extract` is a regular expression with at least one capturing group. Only the text captured by group 1 of each match is masked.
4. **Decide what a miss does.** `onExtractNoMatch` applies when the pattern matches nothing.

| Value | Result when nothing matches |
| :- | :- |
| `"warn"` (default) | The variable passes through unmasked |
| `"deny"` | The variable is removed from the environment sandboxed commands start with |
| `"error"` | Sandbox setup stops until you fix the configuration |

The finished entry masks the password and unsets the variable on a miss:

```json
{
  "sandbox": {
    "credentials": {
      "envVars": [
        {
          "name": "DATABASE_URL",
          "mode": "mask",
          "extract": "://[^:]+:([^@]+)@",
          "onExtractNoMatch": "deny"
        }
      ]
    }
  }
}
```

Group 1 here is `([^@]+)`, the text between the colon after the user name and the `@`. Do not add `decode` to this entry, because `extract` and `decode` can't share an environment variable entry. Keep it out of `.claude/settings.json` and `.claude/settings.local.json` as well, where Claude Code drops `mask` entries.